**Q: I'm new to contributing to the Claude Cookbooks. If someone audits my notebook with the cookbook-audit skill, what will the feedback look like?**

The cookbook-audit skill in anthropics/claude-cookbooks prescribes a report with four parts.

The **Executive Summary** gives the overall score out of 20, then 2-3 bullet points of key strengths and 2-3 of critical issues. **Detailed Scoring** goes through Narrative Quality, Code Quality, Technical Accuracy, and Actionability & Understanding, giving each a score out of 5 with a brief justification and specific examples. **Specific Recommendations** is a prioritized, actionable list of improvements that refers to particular sections of your notebook. The last part, **Examples & Suggestions**, shows excerpts from the notebook alongside concrete suggestions for improving them.